`plan` mode in the Claude Agent SDK lets two kinds of call run without reaching `canUseTool`, the callback that handles approvals. One is a read-only shell command such as `ls`. The other is a `WebFetch` call to a preapproved documentation domain. The outcome is the same whether auto mode's classifier review is on, turned off, or not in effect because auto mode isn't available.